**Q: When does the anthropics/healthcare procedure-coding skill code things like dressings, a swab taken by staff, or a high-throughput lab test?**

All three are on the HCPCS Level II checklist in Anthropic's procedure-coding skill, each with a documentation condition.

- **Supplies dispensed (A-codes):** sterile saline, dressings, trays and ostomy supplies are coded when the note or supply record names the specific item.
- **High-throughput infectious-disease lab tests (U-codes):** these are coded when the lab order or result names the specific assay platform.
- **Specimen collection by facility staff:** this covers a documented swab or draw that the facility bills separately from the lab test.

HCPCS Level II codes are a letter plus four digits, and the A and U names refer to that leading letter.